Anglers photograph their catch, upright or sideways, and a fish-measuring app asks Claude for nose and tail points. Its shortcut of scaling the long side to 1,568 px puts the points off target, since the visual token limit usually decides the size. Anthropic's Python reference computes Claude's size before padding:

```python
import math

def count_image_tokens(width, height):
    return math.ceil(width / 28) * math.ceil(height / 28)

def resized_size(width, height, max_edge=1568, max_tokens=1568):
    def fits(w, h):
        return (
            math.ceil(w / 28) * 28 <= max_edge
            and math.ceil(h / 28) * 28 <= max_edge
            and count_image_tokens(w, h) <= max_tokens
        )

    if fits(width, height):
        return (width, height)
    if height > width:
        resized_h, resized_w = resized_size(height, width, max_edge, max_tokens)
        return (resized_w, resized_h)
    aspect_ratio = width / height
    lo, hi = 1, width  # lo always fits; hi never fits
    while lo + 1 < hi:
        mid = (lo + hi) // 2
        if fits(mid, max(round(mid / aspect_ratio), 1)):
            lo = mid
        else:
            hi = mid
    return (lo, max(round(lo / aspect_ratio), 1))
```

`fits` rounds each side up to a multiple of 28 for the edge test, then compares the token count with `max_tokens`. Portrait images recurse with swapped dimensions, and a binary search along the long edge finds the largest aspect-preserving `(width, height)`. The defaults are standard-tier; high-resolution-tier models use `max_edge=2576` and `max_tokens=4784`.